**Q: Sometimes users get asked to prove who they are again before doing something sensitive. Does the Compliance API record that, and the passkeys involved?**

Yes. That extra identity check is called step-up authentication. In the activity feed returned by `GET /v1/compliance/activities`, a completed check is `step_up_authentication_succeeded` and a failed one is `step_up_authentication_failed`. The passkey used for confirming sensitive actions has its own pair of types: `step_up_credential_enrolled` when a user enrolls it on their account, and `step_up_credential_revoked` when it is removed. To see only the failures:

```
GET /v1/compliance/activities?activity_types[]=step_up_authentication_failed
```